**Q: Plugin developer here. Where does the Claude login option get added, and what problem is it meant to fix?**

You add Claude as a sign-in option from your plugin's MCP server. The feature is Sign in with Claude, announced in beta on December 16, 2026, and it lets people sign up or sign in with their Claude account. Anthropic's stated reason concerns the sign-up step. Claude can suggest a plugin just when a user needs it, but if that user is new to the product, sign-up can often be the point where potential new users fall off. Offering Claude as a sign-in option from the MCP server is intended to make that step simpler.